The endpoints `/v1/agents`, `/v1/sessions`, and `/v1/environments` are the ones to which the data handling status of Claude Managed Agents (beta) applies. Every sub-feature shares one position on HIPAA, including session threads, in which the agents of a multiagent session each do their work. That position is that Managed Agents is not eligible for HIPAA.